PIN mix-ups in a Zoom CoBrowse SDK integration, where the agent ends up with a PIN that is not found, are addressed by three habits. Users should never see provisional or debug PINs. An agent page opened with `?pin=...` should come from a newly generated link rather than a stale bookmark. And the UI should show a single primary PIN, which the cobrowse-sdk troubleshooting guide in the Zoom plugin for Claude says to label clearly as "Support PIN".